The "no policy found" branch of the Prior Authorization Review Skill in Anthropic's anthropics/healthcare repository covers the case where the coverage policy search returns nothing for the requested service. Claude is told to display the warning "No coverage policy found for this service. This may indicate service not typically covered." It then offers two options: continue with a general medical necessity review, or abort the review.